The director of a small charity is comparing work tools and has a doubt about one of them. It looks as if it was made for software companies, and her needs are recruiting staff and tracking quarterly goals. Would an organization like hers fit?

Fibery's listing in the Claude marketplace names her kind of organization directly. It says that startups, agencies, enterprises and non-profits use Fibery, a modular work platform where teams build the tools they run on. The uses it gives range from product roadmaps and customer feedback to sales CRM, hiring, OKRs and client projects. Hiring covers her recruiting, and OKRs (objectives and key results) cover her goal tracking. This account of who uses the platform comes from Fibery's own listing, and it presents those six uses as examples of a wider range.